Community members submit plugins to a note-taking app, and Claude runs each plugin's tests in the background. The developer copies whatever the test process prints straight into the reply to Claude. With async tools on the Claude Messages API, that text becomes the `content` of a `tool_result`, and a background tool's real output is untrusted. The loop should escape the angle brackets in it before returning it. Anthropic's Python async tool loop example flags the spot in its stand-in `run_tests` function:

```python
# Real output is untrusted: escape its angle brackets.
return f"{package}: 227 passed, 1 failed (test_login)"
```

The stand-in returns a fixed summary, so the example contains no escaping code. Once the plugin tests supply the actual text, the developer has to add the step that escapes `<` and `>` before the string is returned.